To get fuller answers when Claude's search of your Microsoft 365 content comes back incomplete, rework the request. Split a complicated ask into simpler questions, quote exact phrases that appear in the content, and tell Claude where to look and which date range to cover. Stating more precisely what you need helps too. These are the fixes for incomplete search results in the Microsoft 365 connector for Claude.